Is 20,000 tokens of reasoning too generous for working out how to stack crates on a pallet? The developer of a pallet-loading tool on Claude Haiku 4.5 can't tell, because the logs record only the allowance sent, never the amount consumed.

The tool uses extended thinking, where a Messages API request sets `thinking` to `{"type": "enabled"}` with `budget_tokens`. That budget is a target, and Claude Haiku 4.5 can stop well short of it, so the number sent doesn't show actual use. The response reports real use in `usage.output_tokens_details.thinking_tokens`. Logging that field beside `budget_tokens` across typical loads gives the developer evidence for tuning the budget, which must stay at 1,024 tokens or more and below `max_tokens`.

Extended thinking is deprecated; Claude 4.7 and later models answer such requests with a 400 error.